**Domain-proof dialog box without a DNS record (Linked billing)**

The domain-proof dialog box for a Linked billing app normally gives a TXT record to add to DNS, but it sometimes displays a message in its place. One example says that the organization already has 20 domain names. Whatever the message describes has to be resolved before the developer can continue, and Anthropic support is the contact for help. Linked billing is a feature of Claude Platform OAuth, which is in beta.